`default_config` and `configs` are the two keys that adjust the built-in `agent_toolset_20260401` toolset in Claude Managed Agents. The first holds the toolset's permission policy, for example `{"type": "auto"}`, under which a call can pause until you approve it. The second is a list of per-tool settings, each identified by `name`; setting `enabled` to `False` there switches that one tool off. This Python entry goes in the `tools` argument of `client.beta.agents.create`.

```python
{
    "type": "agent_toolset_20260401",
    "default_config": {"permission_policy": {"type": "auto"}},
    "configs": [
        {"name": "web_fetch", "enabled": False},
        {"name": "web_search", "enabled": False},
    ],
}
```